**Q: My cleanup script calls `client.beta.skills.delete()` and counts on it being refused when the Skill still has versions. Is that safety net still there in the Anthropic Python SDK?**

No, so review that script before running it on a newer SDK. Version 1.2.0 (2026-08-27) changed `client.beta.skills.delete()` to delete a Skill together with all of its versions. The refusal you describe was the earlier behavior, when the call was rejected while any version existed.

The return type changed in the same release. The method began returning `BetaDeletedSkill` instead of `SkillDeleteResponse`, so update any type hints or imports that use the old name.